`anthropic_beta_vaults` is a data source in the Anthropic Terraform provider, which installs from the source address `anthropics/anthropic` and is in public beta. It lists vaults and exposes them through `items`, a read-only attribute holding a list of vault objects. The data source has three arguments, `betas`, `include_archived` and `max_items`, and every one of them is optional, so an empty block is enough.

```hcl
data "anthropic_beta_vaults" "all" {}

output "vaults" {
  value = data.anthropic_beta_vaults.all.items
}
```